**I'm new to the organization endpoints in Anthropic's Rust SDK. How do I look at our compliance settings, and do I need to find some settings ID first?**

No settings ID appears in the URL. The Anthropic Rust SDK reaches an organization's compliance settings through `client.organization().compliance_settings()`, and both of its methods use the fixed path `/v1/organizations/compliance_settings`. Reading is done with `retrieve(ComplianceSettingRetrieveParams)`, which sends `GET`. Changing the settings is done with `update(ComplianceSettingUpdateParams)`, which sends `POST`. Awaiting either call returns `OrganizationComplianceSettings`.

```rust
// retrieve_params: ComplianceSettingRetrieveParams
client.organization().compliance_settings().retrieve(retrieve_params).await

// update_params: ComplianceSettingUpdateParams
client.organization().compliance_settings().update(update_params).await
```

Watch the spelling: the parameter types use the singular `ComplianceSetting`, while the accessor and the return type are plural.